**`can_use_tool` in the Python Agent SDK**

`can_use_tool` is the field of `ClaudeAgentOptions` that holds custom tool permission logic in the Python Agent SDK. It takes an async callback, and the options object is then passed to `ClaudeSDKClient`. Any tool that the callback is meant to gate must stay out of `allowed_tools`. Entries in `allowed_tools` act as allow rules, and allow rules approve a call before `can_use_tool` runs.

```python
options = ClaudeAgentOptions(can_use_tool=custom_permission_handler)

async with ClaudeSDKClient(options=options) as client:
    await client.query("Update the system config file")
    async for message in client.receive_response():
        print(message)
```